**Q: I'm writing a decider for srt-proxy and figured request bodies get streamed to me in small pieces. Is that how it works?**

No, and this is a known limitation of `srt-proxy`, the standalone HTTP proxy of Anthropic's Sandbox Runtime. When the decider (the process that decides each request) asks for a body with `need_body`, the `body` frame it receives is not chunked. One frame carries the whole body, up to the largest `max` of 32 MiB, which comes to about 43 MiB as base64. The proxy holds both the body and its frame until the decider has read it. That is why the bodies held for the decider at once are bounded, at 64 MiB.